A freelancer keeps his Anthropic key exported in `~/.bashrc` and is building an agent that writes and tests scripts for invoice formatting. He doesn't want scripts the model runs to inherit that key.

The `run_bash` function in Anthropic's orchestration mode example for the Claude API handles this when it launches commands for the `bash_20250124` tool. In Python:

```python
without_keys = ["env", "-u", "ANTHROPIC_API_KEY", "-u", "ANTHROPIC_AUTH_TOKEN"]
proc = subprocess.run(
    [*without_keys, "bash", "--norc", "-c", command],
    cwd=WORK_DIR,
    capture_output=True,
    text=True,
    errors="replace",
    timeout=BASH_TIMEOUT_SECONDS,
)
```

The `env -u` arguments unset both credential variables. The `--norc` flag skips `~/.bashrc`, which could otherwise export the keys again. `WORK_DIR` is the launch directory and the timeout is 60 seconds.

This still isn't a sandbox and is example code only. Commands keep the permissions of the process that started the agent.